Claude Cowork handles a delegated task as a loop with four stages. The user writes a prompt, answers the clarifying questions Claude asks before starting, steers mid-task if the work drifts, and reviews the finished deliverable at the end. The rhythm is less like prompting a chatbot and more like briefing a smart colleague who is about to disappear into a task and come back with something done.